`secure-api-review` is the example skill in Anthropic's AI-native SDLC playbook, stored at `.claude/skills/secure-api-review/SKILL.md`. Its frontmatter sets three triggers, and its body gives Claude four rules on authentication, input validation, audit events and data classification, followed by a script to run and report in the summary.

```markdown
---
name: secure-api-review
description: Apply the API security standard. Use whenever creating or
  modifying an external-facing endpoint, reviewing API code, or
  generating an OpenAPI spec.
---
# Secure API review

When you create or change an API endpoint:
1. Authentication: every endpoint requires the gateway JWT;
   no anonymous routes outside /health.
2. Input validation: validate request bodies against the OpenAPI
   schema and reject unknown fields.
3. Audit: every state-changing endpoint emits an audit event with
   actor, action, entity and timestamp.
4. Data classification: fields tagged pii in the schema must never
   appear in logs or error messages.

Run scripts/check-endpoints.sh and include its output in your summary.
```